A finance partner who supports the legal department signs off on outside counsel spending each month. She wants to know which operations Claude would have for bills and pending sign-offs if it were connected to Mitratech TeamConnect.

The Mitratech Legal plugin, listed in the Claude marketplace, includes five tools that concern her work. Three relate to invoices and rates:

```
get_invoice_line_items
invoice_review_bundle
get_timekeeper_rates
```

Two relate to approvals:

```
list_approval_requests
get_approval_request
```

These names sit beside the abilities that the listing describes in words: Claude can review invoices and their line items, look up timekeeper rates and hours, and list approval requests waiting on the user. She would sign in with her own TeamConnect account, so Claude would see only what her permissions allow.